**Q: Zoom Windows SDK, Smart Summary: which state callbacks exist, and what does "not supported" mean?**

Four callbacks on `IMeetingAICompanionSmartSummaryHelperEvent` report the state of Smart Summary, Zoom's AI-generated meeting summary feature, in the Zoom Meeting SDK for Windows. They are `onSmartSummaryStateNotSupported()`, `onSmartSummaryStateSupportedButDisabled`, `onSmartSummaryStateEnabledButNotStarted` and `onSmartSummaryStateStarted`. The first takes no arguments and means that the meeting doesn't support smart summary. The Zoom plugin's example in Anthropic's knowledge-work-plugins repository notes that the account may not have the feature enabled in that case. The other three each pass a handler pointer, for enabling, starting and stopping the summary respectively.

```cpp
void onSmartSummaryStateNotSupported() override {
    // Meeting doesn't support smart summary
    // Account may not have the feature enabled
}
```